**In a Claude stream the thinking block starts with a blank signature. When does the real one arrive? And do redacted blocks behave the same?**

It arrives just before the block closes. A thinking block opens empty:

```sse
event: content_block_start
data: {"type":"content_block_start","index":0,"content_block":{"type":"thinking","thinking":"","signature":""}}
```

Next come `thinking_delta` events, then exactly one `signature_delta` with the encrypted thinking, then `content_block_stop`.

A `redacted_thinking` block, which holds reasoning redacted for safety as encrypted data, works differently. It arrives complete in `content_block_start`. An estimated token count can follow it; that count is a beta feature requested with the `thinking-token-count-2026-05-13` header. Make your handler tolerate those events even though a redacted block has no text field.